A newly hired office manager at an architecture firm notices that her coworkers write in first names, initials and project nicknames. She wants an assistant that follows those messages without having every term spelled out each time.

Anthropic publishes a skill for this in its GitHub repository anthropics/knowledge-work-plugins. The memory-management skill, at `productivity/skills/memory-management/SKILL.md`, belongs to the productivity plugin, which is primarily designed for Cowork, Anthropic's agentic desktop application, and also works in Claude Code. The skill is a two-tier memory system that decodes shorthand, acronyms, nicknames and internal language, so that Claude understands requests the way a colleague would. She gets it by installing the plugin:

```
claude plugin marketplace add anthropics/knowledge-work-plugins
claude plugin install productivity@knowledge-work-plugins
```